After a colleague pasted a fresh secret into claude.ai, a fitness app's backend engineer saw his monitoring job flag the credential as deleted. The job checks it by a saved ID, gets `404`, and is about to create a replacement.

The job uses the Claude Tag API, which is in beta and limited to Claude Enterprise organizations. The credential belongs to a Claude Tag Bundle, which holds repositories, plugins, credentials and domain entries. When a person replaces a credential's secret in claude.ai, the credential gets another ID. A `404` on the old ID therefore doesn't show that the credential was deleted.

Before creating anything, the job should list the Bundle's credentials and look for one with the same name and hosts. If it finds a match, that is the same credential, and the job should save the new ID in place of the old one.